**Employment Counsel Plugin (`employment-legal`)**

The Employment Counsel Plugin, named `employment-legal`, is part of Anthropic's GitHub repository anthropics/claude-for-legal. It covers five in-house employment law workflows: hiring review, termination review, policy drafting, handbook updates, and jurisdiction-aware wage and hour Q&A. The plugin is organized around a jurisdictional footprint that it learns at cold-start, its first-run setup. From that footprint it knows which states the company is in and what is different about each of them.